Do you need a fresh DNS record for every subdomain, or a renewal of the proof later on? Neither is required. One successful check of `example.com` covers that name and hosts beneath it, such as `app.example.com` and `accounts.example.com`, and the result lasts. In the rules for Sign in with Claude (beta) OAuth apps in the Claude Console, a domain in this state is called a proven domain.